**Our leadership keeps asking for growth from the clients we already serve. How is Zocks supposed to help with that?**

Zocks, an AI assistant for financial advisors, says in its Claude Marketplace listing that firms can use it to grow organically from their existing book of clients. The listing gives two sample searches. One finds every client across the firm who received business sale proceeds this quarter and has had no review since. The other finds clients who mentioned a friend going through a liquidity event. In either case, the firm can then hand each office a list to act on.